**Which betas a long-running Claude search agent turns on**

Summarizing conversation history on the server and assigning a task a total token allowance are both beta capabilities in the Claude Cookbook's June 25, 2026 agentic search harness for the Messages API. Each has its own identifier. Task budgets are enabled with `task-budgets-2026-03-13`, and server-side compaction is enabled with `compact-2026-01-12`. In Python, the harness stores them as `BETAS = ["compact-2026-01-12", "task-budgets-2026-03-13"]`.